One of a junior research analyst's holdings dropped sharply this morning, and her manager asks two things: why it fell, and which other stocks have the traits the team is looking for.

Two capabilities of the Omega Point connector for Claude match these requests. The stock move explainer explains why a name moved, either today or over a window of time, and it draws on factor decomposition plus live news. Security screening searches for securities by factor, thematic and risk characteristics. The analyst can first ask Claude in plain language why the stock moved today, or widen the question to a longer window. She can then ask for a screen using the factor, theme or risk characteristics the team cares about. Both capabilities require an Omega Point account.